`organization_role` is an optional body parameter of the Claude API's Update Service Account endpoint, `POST /v1/organizations/service_accounts/{service_account_id}`. It replaces the service account's org-level role and accepts two role values, `"admin"` and `"developer"`. If the parameter is omitted or sent as `null`, the role stays as it was.

```json
{ "organization_role": "developer" }
```

Choosing `"admin"` may require an interactive credential (a user OAuth token or a Console session), even if the role does not change.